The top-level `system` field of a Claude Messages API request can be outranked later in the conversation. If a mid-conversation system message (a `role: "system"` entry inside `messages`) gives an instruction that conflicts with it, the mid-conversation message takes precedence for the turns that come after that message. The same ordering applies among system messages themselves: when two of them disagree, the one placed later takes precedence over the earlier one. This applies on models that support the feature, such as Claude Opus 5.6 and Claude Opus 5.5.